The Bundle plugins endpoints of the Claude Tag API (beta, Claude Enterprise only) get and update the list of plugins that a Claude Tag Bundle loads into Claude's Slack sessions. They suit three jobs: keeping a version-controlled list of the plugins Claude should load in Slack, handing a team a plugin from a pipeline, and stopping a plugin from loading in Slack. Uploading a plugin or editing its contents falls outside their scope and is handled by the Plugins API.